Noisy command output stays in a Claude Code conversation for every later turn, and Lydia Hallie's "Maximizing the value of your Claude Code sessions" describes three ways it gets reduced. Claude often handles it unprompted with flags and `tail`. Users who would rather not leave it to Claude can use a small hook from the docs that rewrites such commands before execution. The third option is to write down the two or three most-used commands with their quiet flags, for instance `npx vitest run <file> --reporter=dot` for one test file, and keep them in `CLAUDE.md`.